Three times this month, engineering lead Marisol has found changes from Claude Code sessions that nobody checked against the test suite. She wants a session to be held back from finishing until the tests have run.

The plugin-dev plugin in Anthropic's anthropics/claude-plugins-official repository lists a Test Enforcement pattern among its common Claude Code hook patterns. It attaches a prompt-based hook, meaning written instructions rather than a script, to the `Stop` event with the matcher `*`:

```json
{
  "Stop": [
    {
      "matcher": "*",
      "hooks": [
        {
          "type": "prompt",
          "prompt": "Review transcript. If code was modified (Write/Edit tools used), verify tests were executed. If no tests were run, block with reason 'Tests must be run after code changes'."
        }
      ]
    }
  ]
}
```

The prompt asks for a review of the transcript, and its test check is conditional on the Write/Edit tools having modified code. When no tests were run, it says to block with the reason 'Tests must be run after code changes'. The pattern is meant for enforcing quality standards and preventing incomplete work.